Three different ways of limiting the model's reasoning have now failed for a developer whose pet-adoption site writes animal bios with Claude Sonnet 5.6. He wonders whether calling the model through Amazon Bedrock would be more forgiving.

It would not. Claude Sonnet 5.6 and Claude Opus 5.6 return a 400 for `thinking: {type: "disabled"}` and for `thinking: {type: "enabled", budget_tokens: N}` at every effort level, on Amazon Bedrock as well as on the Claude API. His third attempt, `thinking: {type: "between_tools"}`, is the thinking-off mode of Claude Sonnet 5.5 and is also a 400 on both 5.6 models. Changing `effort` rescues none of the three. All three forms should come out of the request body, and the replacement for the budget form is adaptive thinking:

```json
{"thinking": {"type": "adaptive"}}
```